A browser being built on Chromium is not enough to get a supported setup for Claude's browsing extension. Only Google Chrome itself qualifies; other Chromium-based browsers are excluded, and so are mobile devices. Anyone who normally browses in a different Chromium-based browser needs to open Google Chrome before installing Claude in Chrome, the paid-plan extension through which Claude clicks and navigates websites.